`CLAUDE.md` and channel memory split the job of holding conventions in Claude Tag. Conventions about a repository go in `CLAUDE.md`, which loads into the session once Claude clones a repository that an admin granted to the channel. Conventions about a Slack channel go in channel memory, the instructions Claude keeps for one channel and reads in every session there.